An engineering manager reviewing the cloud bill notices a database that exists for one reason: her Model Context Protocol (MCP) servers sometimes pause to ask the user a follow-up question, and the answer has to find its way back to whichever instance asked. The tools themselves store nothing.

This is the expense targeted by Multi Round-Trip Requests, the mechanism in MCP proposal SEP-2322 (created 2026-02-03, status Final). Its aim is to significantly reduce the cost of operating MCP servers at scale in the common case. The saving comes from handling server-initiated requests, such as asking for more input during a tool call, without storage shared across instances and without stateful load balancing. Before planning a migration, her team should note that the mechanism is a breaking change, and that authoritative requirements are in the current MCP specification and its changelog.